Paging stops applying when the Claude Tag API's channel list request is narrowed to a single channel. A cursor sent with it has no effect, a valid limit has no effect either, and the response contains no cursor to follow. The parameter that triggers this lookup is `slack_channel_id` (Java: `slackChannelId`; PHP: `slackChannelID`; C#, Go: `SlackChannelID`), which as a query parameter holds Slack's own channel ID. The Claude Tag API is in beta and available only to Claude Enterprise organizations.